A home-brewing supply shop added a feature that tells customers what to buy for a given beer style. Its designer built the page around a bulleted shopping list, yet Claude Sonnet 5.6 returns the malts, hops and yeast woven into a paragraph. The developer started splitting sentences on commas to fake the bullets.

The cause is in the prompt, which the team copied from its blog-writing tool. It includes this rule:

```text
Instead of listing items with bullets or numbers, incorporate them naturally into
sentences.
```

Claude Sonnet 5.6 follows formatting instructions very closely, and strict formatting prompts can suppress structure that the content needs. When lists are wanted from Claude Sonnet 5.6, remove the rules against them. Here that means deleting the quoted sentence, along with any other line in the Claude API prompt that restricts ordered or unordered lists, and retiring the comma-splitting code.